**`{"type": "stopped"}` and session archives**

`{"type": "stopped"}` is the `result` that workflow runs receive when their Claude Managed Agents (beta) session is archived. The archive ends running and idle (paused) runs alike. A run, one execution of an agent-written multi-agent program, gets the identical result when the agent stops it, and the event does not say which occurred. Do not treat those two as the only causes. After an archive or termination, the agent gets no turn to read how the run ended.